The math-olympiad skill in Anthropic's anthropics/claude-plugins-official repository handles a full problem set by launching one solver workflow per problem, in parallel, each with the same verbatim prompt and a different statement. When all have returned, it runs adversarial verification per problem and compiles one PDF. Problems that pass get their proof; problems that abstain get "No confident solution" with partial notes. The skill forbids solving all the problems in one agent's context, because each needs its own thinking budget and its own fresh-context verifier.